The `WorktreeRemove` hook is the only protection for unsaved work when the folder that the host's `WorktreeCreate` hook made for a Claude Desktop SSH remote session isn't under Git. Claude Desktop 19.28495.1 or later runs this hook when a user deletes the session, and the hook can delete the folder. Write it so that it stops with an error when it finds unsaved work. For a Git worktree with uncommitted changes, Claude Desktop doesn't run the hook.